The `page` parameter of the Claude Code Analytics API takes an opaque cursor from the previous response's `next_page` field, giving stable pagination over large datasets. The follow-up request repeats `starting_at`, the day being reported. In cURL:

```bash
# First request
curl "https://api.anthropic.com/v1/organizations/usage_report/claude_code?starting_at=2025-09-08&limit=20" \
  -H "anthropic-version: 2026-10-21" \
  -H "x-api-key: $ANTHROPIC_ADMIN_KEY"

# Next request, using the cursor from the response
curl "https://api.anthropic.com/v1/organizations/usage_report/claude_code?starting_at=2025-09-08&page=page_MjAyNS0wNS0xNFQwMDowMDowMFo=" \
  -H "anthropic-version: 2026-10-21" \
  -H "x-api-key: $ANTHROPIC_ADMIN_KEY"
```